**Does `/goal` really check in every half hour for as long as my background job runs? And do I lose the goal if I come back to the session later?**

Claude Code 2.1.239, from August 21, 2026, addressed both points. Before it, check-ins on long-running background work repeated every 30 minutes. The release made them back off: 30 minutes, then 1 hour, then every 2 hours. It also made a session resumed from the `claude --resume` picker restore its active goal.

A later release added a cap. Version 2.1.246 (August 25, 2026) limited idle sessions to starting at most three check-ins on long-running background work per goal, and your next message allows three more.